A design agency hosts its asset library tools behind a Claude Enterprise MCP tunnel on Docker Compose. The developer has a new setup token from an Owner and needs to hand it to setup.

On the first host, from the deployment directory, this command prompts for the token:

```bash
(
  printf 'Setup token: '; read -rs API_TOKEN; echo
  export API_TOKEN
  docker compose run --rm -T -e API_TOKEN setup </dev/null
)
```

When setup needs no token, as with your own certificate authority (CA), and you didn't get a new one, run only `docker compose run --rm -T setup`.

Setup writes its CA and the proxy's server certificate to `data/`, and a CA already there is kept. The log of a passing run ends with `init completed successfully`. Research preview tunnels need release 3.0.0 or later.